Expect that you may need to run the test more than once when the Claude Enterprise MCP tunnel already existed and you have just deployed its stack another time. A success recorded by an older install doesn't finish the job. You are done when a `request completed` line with status `200` or `202` appears in the proxy log of the deployment you added, that is, in this install's `mcp-proxy` log.